**A checklist before connecting Claude Code to Google Cloud**

Adaeze, a startup's only infrastructure person, has blocked out an afternoon to run Claude Code through the company's Google account. Last time she set up a cloud tool, she discovered missing pieces one error at a time, so she wants the list up front.

Claude Code can use Claude through Google Cloud's Agent Platform, formerly Vertex AI. Five things should be in place before configuration starts:

* A Google Cloud Platform (GCP) account that has billing enabled
* A GCP project in which the Agent Platform API is enabled
* Access to the Claude models she intends to use, such as Claude Sonnet 4.6
* The Google Cloud SDK, the `gcloud` command-line tool, both installed and configured
* Quota allocated in the GCP region she wants

With those five confirmed, she can sign in with the login wizard or set things up manually.